**forMessages() versus forBetaMessages()**

*Question:* `MessageAccumulator` in the Anthropic PHP SDK has two factory methods. Difference?

*Answer:* They match the two places a Claude stream can come from. `MessageAccumulator` (full name `Anthropic\Lib\Streaming\MessageAccumulator`) collects stream events into one final message, and you create it according to the origin of the stream. A stream opened through `$client->messages` takes `forMessages()`. One opened through `->beta->messages` needs `forBetaMessages()`.

```php
use Anthropic\Lib\Streaming\MessageAccumulator;

// stream from $client->messages
$accumulator = MessageAccumulator::forMessages();

// stream from ->beta->messages
$accumulator = MessageAccumulator::forBetaMessages();
```

After either one, you call `accumulate($event)` for each event, check `isComplete()`, and read `message()`. Any `instanceof` tests in a beta loop also change, because beta events and deltas are the `Beta`-prefixed classes in `Anthropic\Beta\Messages`.